**A POST with no signature headers hit our Inference hooks endpoint. Could it be from Anthropic?**

Only in one situation; otherwise reject it. A Claude Enterprise organization can't enable Inference hooks without a signing secret, and once the secret exists, Anthropic signs everything it sends to your AI security server, the service that returns verdicts. Even the first connection test is signed, since the setup flow generates the secret beforehand.

The exception covers organizations that enabled Inference hooks before a secret was required. Their requests keep arriving unsigned until an administrator generates one. If that describes your organization, accept unsigned requests only until your administrator confirms that the secret exists, and reject them from then on.